`Deployment not found`, like `Model not found`, has three things to check on Claude in Microsoft Foundry. The model must have been deployed. The `model` value (`Model` in C# and Go) must be the deployment name, which by default is the model ID. The model or deployment must be available in your Azure region. This Python call, where `client` is an `AnthropicFoundry` client, targets a Claude Opus 5.6 deployment that kept its default name:

```python
message = client.messages.create(
    model="claude-opus-5-6",
    max_tokens=1024,
    messages=[{"role": "user", "content": "Hello!"}],
)
```